**Q: A customer paid us before we delivered anything, and I'm lost on the bookkeeping. What revenue entries does Anthropic's finance plugin describe for this and the other usual cases?**

Revenue received in advance is deferred. The journal-entry-prep skill in Anthropic's Finance & Accounting plugin (anthropics/knowledge-work-plugins) ties revenue recognition to performance obligations and delivery, and it gives three typical entries:

- **Defer revenue received in advance:** debit cash or accounts receivable, credit deferred revenue.
- **Recognize previously deferred revenue:** debit deferred revenue, credit revenue.
- **Recognize revenue with a new receivable:** debit accounts receivable, credit revenue.

The first entry fits the advance payment, and the second moves that amount into revenue when it is recognized. The skill does not provide financial advice, so a qualified financial professional should review the entries before posting.